Say an MCP connector integration calls its server `localhost:8080`, Claude Opus 5.6 returns a 400 error, and the team settles on `example-mcp` as the replacement. In new conversations, the new name has to go into two request fields. One is `tools`, written `Tools` in the C# and Go SDKs. The other is `mcp_servers`, which appears as `MCPServers` in Go, `McpServers` in C#, and `mcpServers` in PHP and Java.